**The `tools` array in the Claude Messages API**

`tools` is the Messages API request parameter that offers tools to Claude, and it travels alongside the user message. In Anthropic's calendar agent tutorial, a definition holds a `name`, a `description` and an `input_schema`. That last field is a JSON Schema object describing the arguments Claude should pass when it calls the tool. A shortened Python definition:

```python
tools = [
    {
        "name": "create_calendar_event",
        "description": "Create a calendar event with attendees and optional recurrence.",
        "input_schema": {
            "type": "object",
            "properties": {"title": {"type": "string"}},
            "required": ["title"],
        },
    }
]
```